**Anatomy of a Well-Structured Claude Code Prompt**

Chapter 08, the appendix of Anthropic's guide "Scaling agentic coding across your organization," contains a "well-structured prompt example." It is a sample request to Claude Code to build a REST API for user management, and it opens with this command:

```
claude-code --task "Build a complete REST API for user management with authentication, validation, and comprehensive testing"
```

After the tech stack and the endpoint list, the prompt specifies the data model, security, validation, error handling, response formats, testing, additional features, project structure, deliverables, performance considerations and development standards.

The data model is defined field by field, each with a type and constraints. The `id` is a "UUID primary key," the `email` must be unique and validated, and `password_hash` holds a bcrypt-hashed password. Both `role` and `status` are enums, meaning fields limited to a fixed list of values, and each has a default. The `created_at` timestamp is auto-generated and `updated_at` is auto-updated.

Code organization is prescribed as clean architecture, with one folder for each concern:

```
/src
  /controllers    - Request handling logic
  /services       - Business logic layer
  /models         - Data access layer
  /middleware     - Custom middleware (auth, validation, etc.)
  /routes         - API route definitions
  /utils          - Helper functions
  /config         - Configuration files
  /validators     - Input validation schemas
/tests          - Test files mirroring src structure
/docs           - API documentation
/migrations     - Database schema migrations
```

Five development standards come near the end: an ESLint configuration with consistent code style, proper error handling throughout the application, comprehensive logging for debugging, clear code comments and documentation, and a Git-ready project with a proper `.gitignore`. The final sentence asks for "a production-ready API that follows Node.js and REST API best practices, with emphasis on security, maintainability, and comprehensive testing."